# Design note: life of a published listing in the Claude Connectors Directory

This note is for teams whose MCP (Model Context Protocol) server has been published in the Claude Connectors Directory, the single catalog behind claude.ai, Cowork, Claude Desktop, mobile, and Claude Code.

## Observing the server

Health and usage of a published server appear in the developer portal at claude.ai/directory/manage. This is the same dashboard through which the server was submitted.

## Changing the endpoint URL

Each listing points to an endpoint URL, and now and then a provider updates it. Moving from `https://mcp.example.com/sse` to `https://mcp.example.com/mcp` is an example. Such an update is routine and happens on the provider's side, yet it has visible effects for people who added the connector beforehand.

**Existing installs stay where they were.** A connector added before the update goes on using the endpoint it was installed with. In the example, those users remain on the `/sse` address. Their connection keeps working, and the listing change does not affect their authentication.

**The label changes.** An earlier install no longer matches the updated listing, so Claude labels it as custom where it previously showed a named directory connector. Directory connectors and custom connectors run on the same infrastructure.

A user who reports that the connector "turned custom" after an endpoint update is therefore describing the expected outcome of the mismatch between the installed endpoint and the listing.